Consider a Claude Fable 5.1 workload of 4 million input tokens and 1 million output tokens. At base rates of $10 and $50 per million, the input costs $40 and the output $50, for $90 in total. Halving both parts brings them to $20 and $25, or $45. That halving is the 50% discount for Batch API requests, which on Claude Fable 5.1 reduces input and output charges alike.